`session.thread_status_running` is no evidence of a multiagent setup in Claude Managed Agents (beta). The event says that a session thread began executing, and every session emits it for its own primary thread. What multiagent sessions add is cross-posting: transitions of child threads also appear on the primary stream.